Priya leads platform engineering at a logistics company that runs most of its systems in Google Cloud. Her developers sign in through a Claude apps gateway, and she wants their requests answered by the Claude API that Anthropic itself operates, but reached through the company's own Google Cloud project.

The service that matches this is Claude Models on Google Cloud (Anthropic managed), the Anthropic-operated Claude API accessed through your Google Cloud project. In the gateway's `gateway.yaml`, the `upstreams` list says where inference goes. Priya adds an entry whose provider is `anthropicGoogleCloud`:

```yaml
upstreams:
  - provider: anthropicGoogleCloud
    project_id: example-prod
    workspace_id: wrkspc_01ABCDEFGHIJKLMN
    auth: {}
```

Her gateway replicas must run Claude Code v2.1.307 or later before she adds it. This provider is separate from `vertex`, which sends requests to Google Cloud's Agent Platform.